A photographer tells Claude she wants a reusable helper for editing pictures, but she has given no detail about what it should do and has little patience for a long questionnaire.

In Step 1 of its creation process, the skill-creator skill in Anthropic's financial-services repository has Claude ask questions to understand how a skill (a package that extends Claude) will be used. For an image-editor skill, its sample questions include:

- "What functionality should the image-editor skill support? Editing, rotating, anything else?"
- "Can you give some examples of how this skill would be used?"
- "What would a user say that should trigger this skill?"

Another sample question proposes likely requests, such as "Remove the red-eye from this image," and asks whether she imagines other uses. To avoid overwhelming users, the guide advises against too many questions in a single message: start with the most important ones and follow up as needed.